`Filename`, on a file listed for a Claude Managed Agents session (beta) in the Anthropic Go SDK, holds a name that the agent or the uploader chose. The downloading program did not pick it, so it should not become the path on disk. The file ID serves as the saved name instead, inside a directory per session, while `Filename` can still be printed.

```go
outDir := filepath.Join("session_files", session.ID)
if err := os.MkdirAll(outDir, 0o755); err != nil {
    panic(err)
}

// f is a listed file, data its downloaded bytes
if err := os.WriteFile(filepath.Join(outDir, f.ID), data, 0o644); err != nil {
    panic(err)
}
fmt.Printf("%s %q\n", f.ID, f.Filename)
```